Technicians who service wind turbines send in photos of worn parts, write their notes in Danish, Spanish or Polish, and work from manuals that run to hundreds of pages. The developer of their maintenance app has stitched together one service for pictures, another for translation and a third for diagnostic scripts, and the chain keeps breaking.

One current Claude model can be tried on the whole job. Claude Fable 5.2, Claude Opus 5.6, Claude Sonnet 5.6 and Claude Haiku 5.5 excel at image processing, multilingual tasks, long-context handling, coding, reasoning and honesty. Each accepts text and images, returns text, and has a context window of 1M tokens.

For most workloads, Anthropic suggests starting with Claude Opus 5.6, whose Claude API ID is `claude-opus-5-6`. An organization that uses zero data retention should check the data retention requirements before choosing Claude Opus 5.6 or Claude Fable 5.2.